An unfamiliar workspace ID has appeared on the spend dashboard of a comic-lettering tool, while the row labeled "Default" has dropped to nothing. Nobody created a new workspace.

The dashboard belongs to a Claude Console organization and recently moved from the legacy Usage and Cost API to the beta Usage and Cost Analytics API. The legacy API marked the default workspace with `workspace_id: null`, and the dashboard translated that into "Default". The Analytics API reports the default workspace's real `workspace_id`, like any other workspace. The fix is to find that ID with the List Workspaces endpoint or in the Claude Console and attach the label to it.

A Claude Enterprise integration that authenticates with an Analytics API key behaves differently. It gets `null` for both `workspace_id` and `api_key_id`, so this change to the default workspace does not apply there.